**Q: For an html-plan mockup, shouldn't I draw the whole app window so the reader has full context?**

Usually not. The html-plan blocks reference says a `doc-mock`, the element that shows real HTML in a frame, should draw the smallest region that makes the point: one card, one menu or one row. Set the design width `w` to 480 or less and use `frame="none"`. At that size the mock stays readable on a phone. An opening tag such as `<doc-mock frame="none" w="440">` fits the guidance. A full window is an overview only, and when you do draw one, add `thumbnail` to say that you mean it.